Two messages, "File {path} not found, creating default" and "Cannot access {path}, using default", come from a Python `process_file(path)` function written for an Agent Skill on Claude Platform. The first follows a `FileNotFoundError`, after which an empty file is written. The second follows a `PermissionError`, where a default is used. Both cases end in `return ""` instead of a failure like the one below, which leaves Claude to figure things out.

```python
def process_file(path):
    # Just fail and let Claude figure it out
    return open(path).read()
```

Handling errors inside the script is the guideline named "solve, don't defer".